A person who contributes work to Anthropic's claude-tag-plugins project keeps all right, title, and interest in it, with one exception: the license given to Anthropic and to those who receive software distributed by Anthropic. The contributor's rights to use that work for any other purpose stay unchanged. These assurances, along with the statement that the terms protect the Contributor as well as Anthropic and its users, come from version 2.2 of the project's Individual Contributor License Agreement.